# Component View and Client View Compared

The Zoom Meeting SDK gives web developers two ways to show a meeting. The Embed Meetings guide in the Zoom plugin for Claude (Anthropic's knowledge-work-plugins repository) includes setup code for both, and the two differ in purpose, import, startup sequence and spelling.

| | Component View | Client View |
|---|---|---|
| Experience | Extractable, customizable UI elements in a specific DOM element | Full-page meeting with the traditional Zoom UI |
| Import | `ZoomMtgEmbedded` from `@zoom/meetingsdk/embedded` | `{ ZoomMtg }` from `@zoom/meetingsdk` |
| First calls | `ZoomMtgEmbedded.createClient()` | `ZoomMtg.preLoadWasm()`, `ZoomMtg.prepareWebSDK()` |
| Passed to init | `zoomAppRoot`, `language: 'en-US'` | `leaveUrl`, `success` callback |
| Join call | `client.join()` | `ZoomMtg.join()` |
| Password field | `password` | `passWord` |

In Component View the developer creates a client object, points `zoomAppRoot` at an element such as `document.getElementById('meetingSDKElement')`, and joins afterward. The application's own interface can then be built around that element.

Client View works through the `ZoomMtg` object. It loads dependencies first, and the join happens inside the `success` callback handed to `ZoomMtg.init()`.

Control flow differs as well. The guide's full Component View example calls `client.join()` with `await`, while its Client View example gives `ZoomMtg.join()` a pair of callbacks:

```javascript
// Component View
await client.join({
  sdkKey: SDK_KEY, signature: signature,
  meetingNumber: '123456789', password: 'password',
  userName: 'John Doe', userEmail: 'john@example.com'
});

// Client View, inside the success callback of ZoomMtg.init()
ZoomMtg.join({
  sdkKey: SDK_KEY, signature: signature,
  meetingNumber: '123456789', passWord: 'password',
  userName: 'John Doe', userEmail: 'john@example.com',
  success: (res) => { console.log('Joined meeting', res); },
  error: (err) => { console.error('Join error', err); }
});
```